**Cancelling MCP OAuth and loading several MCP config files**

Backing out of an MCP OAuth authentication flow takes one key, Esc, as of version 1.0.73 of Claude Code, Anthropic's agentic coding tool for the terminal. Users who keep MCP configuration in more than one file were covered by the same version, which accepts several config files at once in the form `--mcp-config file1.json file2.json`.